Crew schedulers at a ferry company hear about budget decisions in the company's own staff app. The developer now has to record each verdict on a request for a higher Claude Enterprise cap.

The Spend Limits API resolves an increase request in one of two ways, both keyed on the request's ID. Approval needs the new cap in minor units such as cents, because the request itself carries no amount. The Python SDK calls are:

```python
import anthropic

client = anthropic.Anthropic()

def resolve(request_id, approved):
    requests = client.beta.organization.spend_limits.increase_requests
    if approved:
        return requests.approve(request_id, amount="75000", suppress_notification=True)
    return requests.deny(request_id, suppress_notification=True)

resolve("slir_01AbCdEfGhIjKlMnOpQrSt", approved=True)
```

Passing `suppress_notification: true` is right here since the staff app informs the requester. Both endpoints require an Enterprise Admin API key with `write:spend_limits` and are unavailable to Claude Platform (Claude Console) organizations.